With the math-olympiad plugin already installed in Claude Code, a retired actuary who enjoys old contest papers looks for a special command to start it. An ordinary prompt is enough. The README of this Anthropic plugin shows the usage as follows, where `[statement]` is replaced by the text of the problem:

```
> Solve this IMO problem: [statement]
```

The plugin's skill auto-triggers, meaning that it activates by itself, on terms such as "IMO", "Putnam", "olympiad" and "verify this proof". The README ends that list with "etc.", so these four are examples and not the full set. If the actuary has written an argument of his own, including the phrase "verify this proof" in the prompt also triggers the skill.